A debate-practice app opens each new round by sending the agent's closing argument from the previous round as the first message. Nearly every round starts cleanly, but a few fail at once with a 400 error.

The app uses Claude Managed Agents (beta) and copies the content blocks of an `agent.message` straight into a `user.message`. In the failing rounds, the copied content includes this block:

```json
{"type": "redacted"}
```

It is a placeholder for content withheld by Anthropic model policy. It carries no other fields, so it holds no text to recover. Such blocks appear only in content that the platform emits, and the API rejects any user event containing one with a 400 error.

The fix is a filter in the carry-over step: drop every block whose `type` is `redacted`, then send the remaining blocks.